"First result" and "late result" describe timing in async tools, the Claude Messages API feature (select models, such as Claude Mythos 5.1) in which one tool call receives several results. The first result sits in the `user` message immediately following the call. Any result for that call sent afterward is a late result. Two kinds of late result exist: a progress update, which has `status: "running"` and leaves the call open, and the final result that carries the async call's outcome and ends it.